**My workload only sends prompts to Claude. Is there a narrower scope than `workspace:developer`?**

*I was under the impression every Workload Identity Federation rule for app traffic had to be developer-scoped.*

There is a narrower one: `workspace:inference`. Put it in the federation rule's `oauth_scope`, and the minted access token can call the inference endpoints in the rule's workspace. Those are Messages (streaming and token counting included), Models, and the OpenAI-compatible chat endpoint.

This scope suits workloads like yours, which just call Claude and never manage Files, Skills, or other resources. If the service later needs Files, Skills, or Managed Agents, `workspace:developer` is the scope that grants them.